"Are we on track with spend" is a question that needs two things: how much has been spent so far this month compared with the budget, and where each channel is forecast to land at month's end. The Supermetrics Ads & Marketing Analytics plugin for Claude supplies both across ad platforms, as analysis only, in a skill named `budget-pacing`.